**I asked for automation and Claude suggested I export the data by hand every week. Isn't that a cop-out?**

It is deliberate. When the only automation left is a screen-level workaround, which any change to the vendor's interface can break, the build-connector skill in Anthropic's Small Business plugin says recommending the manual export is usually the right call. It adds that owners respect being told. Its sample wording describes the workaround as "held together with tape," with no warning of failure beyond the data stopping, and then asks:

```
Before we go there: can you export this manually once a week? Less clever,
but it'll still work next year.
```